**True or false: four claims about the Claude Compliance API**

Decide on each statement before reading its answer.

**1. A key that can retrieve claude.ai chats can also delete them.**

False, unless it holds a second scope. A Compliance Access Key, the key type that primary owners and organization owners create in claude.ai, retrieves chats, files, and projects with `read:compliance_user_data`. Deleting those items calls for `delete:compliance_user_data`.

**2. Claude Code and Cowork transcripts are read with the same scope as chats.**

True. With `read:compliance_user_data`, a Compliance Access Key lists the sessions that users run in Claude apps and agents, Cowork and Claude Code among them, and fetches each transcript. A call made with a key that lacks an accepted scope gets a 403 in this format:

```json
{
  "error": {
    "type": "permission_error",
    "message": "Missing required scopes. Got: ['read:compliance_activities'] Needed one of: ['read:compliance_user_data', 'read:org_audit']"
  }
}
```

The key in this response carries only the scope for reading activity events.

**3. The organization admin of any Claude Console organization can disable the Compliance API.**

False. Where a Claude Console organization has Enterprise Frontier Safeguards, it can't switch the Compliance API off on its own. The reason is that Safety Cases and Access Transparency both rely on it.

**4. An organization that can't disable the Compliance API has someone to ask.**

True. It should contact its Anthropic account team, or reach Anthropic support at https://support.claude.com.